**I'm new to the Anthropic Terraform provider and I'm listing our telemetry destinations. Is there a field that tells me what actually goes into the spans each one gets?**

Yes. Look at `items.traces.content_mode` in the `anthropic_telemetry_destinations` data source. It is a read-only String that says what the exported spans contain, and it has two available values: "metadata_only" and "content". The attribute sits inside the `traces` block of each item, which groups the destination's trace settings. It also decides whether the neighboring size limit, `max_content_bytes`, is in effect: a destination in `metadata_only` mode keeps that value, and the limit applies once `content_mode` is `content`.